A procurement-side lawyer at a construction firm notices that her reviews keep getting sent upward for amounts she is comfortable approving. She wonders whether she must start setup over. The cold-start-interview skill in the `commercial-legal` plugin (Anthropic's claude-for-legal repository) closes with a note headed "Your practice profile learns." It says that when a skill's output feels off, that is usually a position to tune, and the output will say which one. She can ask in plain words, "change my escalation threshold to Y" or "update my playbook to prefer X", and the relevant skill writes the change to the profile, the file recording her team's positions. The note describes the improvement this way: "Ten minutes of setup gets you a working profile. A month of use gets you one that reads like you wrote it yourself."